Before trusting that a tool call's `input` matches the tool's `input_schema`, an application should check why the Claude API response ended. An early stop such as `max_tokens` can leave a streamed call cut short, so conformance is not assured there. A stop reason of `tool_use` is the case in which the input strictly follows the schema. That conditional promise belongs to strict tool use, which a tool definition requests through `strict: true`.